`dontAsk` is a Claude Code permission mode meant for locked-down CI and scripts. It runs file reads inside your working directories and pre-approved tools without asking. Any call that would normally raise a permission prompt is denied instead, although a mod you installed can still approve some of those calls. This example pre-approves a test command and reads:

```
claude -p "run the test suite" --permission-mode dontAsk --allowedTools "Bash(npm test)" "Read"
```